**`dealstage` and `hs_next_step` compared: two fields `crm-autopilot` holds for approval**

Anthropic's small-business plugin, kept in the anthropics/knowledge-work-plugins repository, includes the `crm-autopilot` skill. A gotchas reference for that skill sets out, in Good / Bad pairs, the edge cases most likely to produce bad CRM data. Two of them involve a HubSpot field that an incoming email seems to call for changing: `dealstage`, the deal's pipeline stage, and `hs_next_step`, the recorded next step.

| | `dealstage` | `hs_next_step` |
|---|---|---|
| Trigger | An email says something like "we're moving forward" | During cleanup, a recent email suggests a step different from the one the owner set |
| Why the email can mislead | Customers also use the phrase about an evaluation or a procurement step | The owner's value may rest on a phone call, a Slack thread or a private note that the skill can't see |
| Harm from writing anyway | Auto-advancing a stage is destructive to the pipeline | Overwriting erases real work |
| What Claude is told to show | The evidence and the current stage | The current value and an explicit proposed change, appending or replacing |
| Condition for writing | The owner's explicit go-ahead | The owner's approval |

In the Bad example for the first field, Claude reads "we're moving forward" and writes Closed Won. In the Bad example for the second, it replaces "wait for legal review" with "schedule pricing review." The Good version of the latter proposes "wait for legal review; then schedule pricing review" and asks for approval.

Both rules rest on the same reasoning: the owner has context that the skill lacks.